**Question:** We want Claude to work with Excel files and also follow our team's own reporting process. Do we have to build Skills for both?

**Answer:** You only need to build the second. The initial release of Agent Skills (folders of instructions, scripts, and resources that Claude loads dynamically), launched in beta on October 16, 2025, included two kinds:

- **Anthropic-managed Skills** are prebuilt, and cover PowerPoint (.pptx), Excel (.xlsx), Word (.docx), and PDF files.
- **Custom Skills** are ones you create to package domain expertise and organizational workflows. You upload them through the Skills API, using the `/v1/skills` endpoints.

The prebuilt Excel Skill fits the spreadsheet work, and your reporting process fits a Custom Skill. Either kind requires the code execution tool to be enabled.